Clinical Monitoring, numbered 10.1.7 in the NIH/FDA clinical trial protocol template used by the clinical-trial-protocol skill in Anthropic's healthcare repository, calls for a general description of how the conduct and progress of the investigation will be monitored. The protocol writer states who will conduct the monitoring, its type, frequency and extent, who will be given monitoring reports, and whether independent audits of the monitoring will take place. This description may refer to a separate, detailed clinical monitoring plan.